**Worked example: tidying project notes with Claude Code in Cursor**

Priya keeps her team's setup guide and meeting notes as text files in one folder, and she edits them in Cursor. She writes little code, but she wants Claude's help with these files. The Claude Code extension suits the job, because it serves documentation and notes as well as code.

*Installing.* Since her editor is Cursor, she opens the Cursor install link:

```
cursor:extension/anthropic.claude-code
```

A page opens, and she clicks **Install**.

*Signing in.* With the extension installed, her next move is to open Claude Code and sign in. Her Claude plan includes Claude Code, so at the sign-in screen she clicks **Claude.ai subscription** and finishes in the browser. Someone who pays for API usage would click **Anthropic Console** there.

*Asking for the work.* With the folder open as her project, she types a request in the chat panel, the pane that the extension adds for talking to Claude:

> Read last month's meeting notes, create a summary file, and correct the outdated steps in the setup guide.

The request draws on three things Claude can do through the extension: read files (the notes), create files (the summary), and edit files (the guide). Claude can also run commands, so Priya could ask it to run one that the setup guide lists.